**Say a subscriber of ours deletes their Claude account. Does our copy of their account get removed, and can they still get in?**

Nothing tells your app that it happened: Anthropic sends no notification. The person can no longer use Sign in with Claude (a beta service), and what happens to their account in your product is your decision.

Whether they can still get in depends on the other login methods you offer, and every account should have one. Deletion isn't the only way to lose access. Some people in Claude Enterprise organizations can't sign in with Claude, even if that's how they signed up earlier.